Headroom, noise floor and smallest actionable improvement are the three figures that the `/claude-api hillclimb` workflow compares before it iterates on a Claude-powered app against a fixed eval. Headroom equals the ceiling minus the baseline score. The noise floor is taken on the target metric and is the half-width of the paired-difference confidence interval at the current n × R, meaning n cases run for R repetitions (reps). The third figure is the smallest gain the user would act on. The comparison uses the baseline at the rep count it was actually run with.